**Faster activation or fresher skill content**

An agent that should notice edits to a skill file between one activation and the next, or that should hold less in memory overall, can wait until a skill is activated and then read it from the `SKILL.md` path saved as `location`. An agent that values quick activation can instead keep the content from the moment of discovery. Both designs are valid in an Agent Skills client, and the content in question is the skill's body, the markdown that follows the YAML frontmatter.